`admin` and `test-util` are Cargo features of the `anthropic` crate, Anthropic's beta Rust SDK for the Claude API. A Cargo feature is an optional part of a crate that a project switches on. The `admin` feature enables the Admin API. The `test-util` feature supplies a mock for tests and is added as a dev dependency.

```bash
cargo add anthropic --features admin
cargo add --dev anthropic --features test-util
```